The `description` field in SKILL.md frontmatter, the YAML metadata at the top of a skill's main file, should be written in third person with concrete, specific trigger phrases that users would actually say. That is the guidance of the plugin-dev plugin's skill-development skill, whose template has `name`, `description` and `version` fields:

```yaml
---
name: Skill Name
description: This skill should be used when the user asks to "specific phrase 1", "specific phrase 2", "specific phrase 3". Include exact phrases users would say that should trigger this skill. Be concrete and specific.
version: 0.1.0
---
```